The kitty keyboard query determines which terminals benefit from a keyboard improvement in Claude Code 2.1.269. That release improved keyboard support over SSH and in terminals that Claude Code does not recognize. Any terminal that answers the query now gets Shift+Enter and the Ctrl+Shift shortcuts. The changelog names foot and Alacritty 0.16+ as examples of such terminals.